# Worked Example: Putting a Claude Session Call Inside Your Own Trace (TypeScript)

Suppose a service named `my-service` has a step that asks an existing session to summarize open issues. The team wants that step, the Anthropic SDK call and the Claude API's work to show up in one OpenTelemetry trace. A trace is a tree of spans, each one a timed operation.

The rule is to call the Anthropic TypeScript SDK from inside a span of your own. Here `client` is an `Anthropic` client and `session` is a session created earlier; the method lives in the SDK's `beta` namespace.

```typescript
import { trace } from "@opentelemetry/api";

const tracer = trace.getTracer("my-service");

await tracer.startActiveSpan("summarize_issues", async (span) => {
  try {
    await client.beta.sessions.events.send(session.id, {
      events: [{ type: "user.message", content: [{ type: "text", text: "Summarize the open issues" }] }],
    });
  } finally {
    span.end();
  }
});
```

`trace.getTracer` returns a tracer for the service, and `startActiveSpan` runs the callback with `summarize_issues` as the active span. Because `span.end()` is in `finally`, it runs whether the send succeeds or throws. The resulting hierarchy has `summarize_issues` at the top, the SDK span beneath it, and the API span beneath that.

Code that reaches the Claude API through raw HTTP or a different client has to pass the context along itself. Inject the active span's trace context into the object holding the request headers:

```typescript
import { context, defaultTextMapSetter } from "@opentelemetry/api";
import { W3CTraceContextPropagator } from "@opentelemetry/core";

new W3CTraceContextPropagator().inject(context.active(), headers, defaultTextMapSetter);
```